**Q: An agreement I'm reviewing still cites an older version of the EU SCCs. That's fine under Anthropic's compliance-check skill as long as some version is attached, isn't it?**

No. The compliance-check skill in Anthropic's legal plugin treats outdated SCCs (standard contractual clauses) as an invalid transfer mechanism, and its standard position is to require the current EU SCCs, the 2021 version.

For international transfers, its Data Processing Agreement (DPA) checklist first verifies that a transfer mechanism is identified: SCCs, an adequacy decision, BCRs (binding corporate rules) or another valid mechanism. If SCCs apply, it checks that the June 2021 version is used. It also checks that the appropriate SCC module has been selected from C2P, C2C, P2P and P2C. The skill is not legal advice and advises verifying current requirements with authoritative sources.